**Q: I'm planning a Claude Code mod that reads the whole session history, redacts it, and keeps a copy in the mod's store. Any limits I should plan around?**

Each step has one. `$.session.messages()` returns the newest 4,096 entries, so in a session with more entries than that you won't get the oldest ones.

`$.session.redact` accepts up to 100,000 characters of text. A call with longer text rejects, so check the length of what you pass instead of handing it the whole history as one string.

`$.store` holds 4 MiB of JSON in total. That figure is the overall capacity and not an allowance for each value, so a full copy of a long session may not fit alongside whatever else you keep there.